Anthropic's apt repository is the highly recommended way to install Claude Desktop (beta on Linux) on Ubuntu or Debian. With it, new versions come through the system's normal package updates. In a terminal, run:

```bash
sudo curl -fsSLo /usr/share/keyrings/claude-desktop-archive-keyring.asc https://downloads.claude.ai/claude-desktop/key.asc
echo "deb [signed-by=/usr/share/keyrings/claude-desktop-archive-keyring.asc] https://downloads.claude.ai/claude-desktop/apt/stable stable main" | sudo tee /etc/apt/sources.list.d/claude-desktop.list
sudo apt update && sudo apt install claude-desktop
```

The first line saves the key, the second adds the repository, and the third installs the package. Then open Claude from the applications menu, or run `claude-desktop` in a terminal, and sign in.